**Pointing claude.ai at a GitLab plugin project**

A plugin marketplace on gitlab.com or a self-managed GitLab instance is identified to claude.ai by the project's HTTPS URL, such as `https://gitlab.example.com/platform/claude-plugins`. An Owner must already have added the host's GitLab configuration, which is in public beta. The URL is entered after opening **Organization settings** and using the **Add plugins** button on the **Plugins** page or the **Add** button on the **Plugins & skills** page. From either button, the option to pick is **Sync from GitLab**.